To understand how its customers behave, Cox Communications took the classic machine learning and data science it already had and built six layers of data and AI-generated inferences on top of them. The company calls this project The Cube. The description comes from Eric Pace, who leads Cox's Center of Excellence for AI, speaking in Anthropic's June 25, 2026 customer Q&A with the company.